`downloadable` is an optional boolean in the file metadata objects that List Files (`GET /v1/files`) returns in the Claude API's beta Files API. It states whether the file can be downloaded, and its default is `false`. In this excerpt of a metadata object, the file `document.pdf` is marked as not downloadable:

```json
{
  "id": "file_011CNha8iCJcU1wXNR6q4V8w",
  "filename": "document.pdf",
  "downloadable": false
}
```